Message Batches API pricing on the Claude API is 50% of standard prices, and the reduction covers all token usage. The endpoint, `POST /v1/messages/batches`, takes Messages API requests and works through them asynchronously. A developer therefore gets no reply at submission time: the batch is created first, polled until it completes, and its results are retrieved afterwards.